**A bug that crosses the UI and the server code**

Some fixes span two codebases, so the agent needs both in a single sandbox. With Claude Managed Agents (beta), you describe each repository separately, giving its URL, a GitHub token and the directory to clone into, here `/workspace/frontend` and `/workspace/backend`. Those descriptions are `github_repository` entries in the session's `resources` array, named `Resources` in C# and Go. This Python call assumes an SDK `client` plus an existing `agent` and `environment`:

```python
session = client.beta.sessions.create(
    agent=agent.id,
    environment_id=environment.id,
    resources=[
        {
            "type": "github_repository",
            "url": "https://github.com/org/frontend",
            "mount_path": "/workspace/frontend",
            "authorization_token": "ghp_your_github_token",
        },
        {
            "type": "github_repository",
            "url": "https://github.com/org/backend",
            "mount_path": "/workspace/backend",
            "authorization_token": "ghp_your_github_token",
        },
    ],
)
```